# Permission updates in the TypeScript Agent SDK

The Claude Agent SDK for TypeScript (`@anthropic-ai/claude-agent-sdk`) represents a change to permissions as a `PermissionUpdate`. The type is a union of six object shapes, and the `type` field says which shape a value has. The six fall into three families.

**Rule operations.** `addRules`, `replaceRules` and `removeRules` share one layout. Each carries `rules`, an array of `PermissionRuleValue`, and a `behavior`. A `PermissionRuleValue` must name a tool in `toolName` and may add a `ruleContent` string. The `behavior` is a `PermissionBehavior`, which has exactly three members: `"allow"`, `"deny"` and `"ask"`.

```typescript
type PermissionRuleValue = {
  toolName: string;
  ruleContent?: string;
};

type PermissionBehavior = "allow" | "deny" | "ask";
```

**The mode operation.** `setMode` has neither rules nor a behavior. Its payload is `mode`, of type `PermissionMode`.

**Directory operations.** `addDirectories` and `removeDirectories` take `directories`, a plain `string[]`.

All six shapes require a `destination`, typed `PermissionUpdateDestination`, which states where the change applies:

| Destination | Meaning |
| - | - |
| `"userSettings"` | Global user settings |
| `"projectSettings"` | Per-directory project settings |
| `"localSettings"` | Local project settings |
| `"session"` | The current session only |
| `"cliArg"` | CLI argument |

Because `behavior` sits on the update and not on the individual rule, all the rules in one update share the same behavior. Code that wants to allow one tool and deny another therefore builds two `addRules` values.